Claude for Manufacturing is the manufacturing plugin listed on the claude.com plugin marketplace. Its listing describes it as a set of "skills for the work a plant actually runs on" and names five kinds of task: joining exports and systems into one dataset, quoting make-to-order jobs from drawings, writing nonconformances and 8Ds (eight-discipline problem-solving reports), diagnosing breakdowns, and reporting the morning numbers.